# Worked example: reviewing a Canopy build in Phase 4

Suppose a reviewer checks a build of Canopy, the JIRA-like app specified in prompts/canopy/BUILD_PLAN.md in Anthropic's archived repository anthropics/riv2025-long-horizon-coding-agent-demo. The build has reached Phase 4, Integration + Polish, which covers user preferences and theme switching, export/import, keyboard shortcuts, animations, dark theme completion, performance optimization, E2E tests against the running frontend and API, and final bug fixes. The observations below are hypothetical, and the thresholds are the plan's.

**The first load takes 1.6 seconds.** This passes, since the initial load must be under 2 seconds and instant afterward.

**Switching views takes 350ms.** This fails the limit of under 200ms.

**One dialog needs a mouse.** Keyboard-only use must be fully supported, so it fails. A button with no visible focus state would also fail, because all interactive elements need one.

**The tablet layout is plain but usable.** This passes. Mobile and tablet must be responsive and functional but are not the primary target.

**An empty backlog shows a blank panel.** Empty states must guide users to next actions, just as error messages must be helpful and actionable, so this fails.

**The dark theme is half finished.** The plan wants it fully polished, "not an afterthought". The reviewer also checks for a consistent forest canopy palette, spacing on an 8px grid and animations smooth at 60fps.

**The build output is inspected last.** The reviewer runs:

```bash
npm run build
```

It passes if dist/ holds a single index.html and an assets/ folder of content-hashed JS/CSS bundles, works from any static host, supports SPA routing and back/forward navigation, and has no CORS issues or external runtime dependencies.